**Finding watch, mobile and anti-abuse sign-in events**

Signing an Apple Watch in to Claude by way of the Claude app on the user's iPhone is logged in the Claude Compliance API feed as `apple_watch_login_succeeded`. An attempt at an anonymous mobile login shows up as `anonymous_mobile_login_attempted`. When an external anti-abuse service reports a consequential decision about an attempt to sign in or sign up, `GET /v1/compliance/activities` lists it under the type `abuse_decision_received`.